**Q: Our repo has one thing that must never happen and one step that must always happen. Claude Code has slipped on both. I assume I need a sharper prompt, so how should I word it?**

Wording won't close this gap. A prompt alone can't guarantee that Claude Code never does something or always does something, because Claude, the model, reads the prompt and decides what to do with it.

Enforce rules that can't have exceptions through configuration instead. Hooks, deny rules and managed settings are applied by Claude Code itself, the harness around the model, rather than left to Claude's judgment. Hooks control what gets done, while deny rules and managed settings control what Claude can touch.